"Can one tool definition do both?" asks a developer at a custom print shop. His Go service looks up orders. He wants code run by Claude to reach that lookup, and he wants a sample order number attached to it.

It can. The Anthropic Go SDK combines programmatic tool calling (`AllowedCallers`) and input examples (`InputExamples`) on a single `ToolParam`, declared beside the code execution tool:

```go
Tools: []anthropic.ToolUnionParam{
    {OfCodeExecutionTool20260120: &anthropic.CodeExecutionTool20260120Param{}},
    {OfTool: &anthropic.ToolParam{
        Name:           "lookup_order",
        Description:    anthropic.String("Look up an order by id. Returns it as JSON."),
        InputSchema:    anthropic.ToolInputSchemaParam{Properties: map[string]any{"order_id": map[string]any{"type": "string"}}, Required: []string{"order_id"}},
        AllowedCallers: []string{"code_execution_20260120"},
        InputExamples:  []map[string]any{{"order_id": "A-1001"}},
    }},
},
```

Neither field is beta. When a pending call comes back as a `ToolUseBlock`, his next request must carry the container id, or the API rejects it. That request's user message must hold only `tool_result` blocks.